The `DECISION | LABEL | REASON` format is a single-line final answer that Anthropic tested on a 20-issue triage job using Claude Sonnet 5 with prompt caching on, in August 2026. The instruction read:

```text
4. Finish with exactly one line in this form: DECISION | LABEL | REASON where DECISION is one of: triage-now, needs-info, close-duplicate; LABEL is one of: bug-confirmed, needs-more-info, duplicate-candidate, feature-request, upstream-issue, perf, ui-polish; REASON is one clause under 15 words. Output nothing after that line.
```

Compared with the original two-line answer (a LABEL line and a SUMMARY line), it used 39% fewer output tokens and cost 13% less per run, averaged over three runs at list prices.